**Q: My bulk transaction CSV keeps failing in TRES with a missing required column error, but I have a `wallet_address` column right there. What's wrong?**

The header name is wrong. TRES bulk manual transaction / sub-transaction CSV uploads use exact display-name columns, so that header should read `Organizational Wallet`, not `wallet_address`.

The TRES Finance plugin for Claude Code has a skill for this situation, `tres-upload-tx-header-validation`. It validates or fixes the header row of these CSV files, and it is intended for use when uploads fail with missing required column errors. Besides the exact display names, it documents the column order, so you can check both the wording and the sequence of your headers.